A senior engineer is reviewing a pull request that adds several shortcuts to the company's Claude Code plugin. The checks sit at the bottom of each file and the failure messages say little, and she wants a short standard to give the author.

The command-development skill of the plugin-dev plugin lists four best practices for validation in slash commands. Validate early in the command. Provide helpful error messages. Suggest corrective actions. Handle edge cases gracefully. The skill's own examples follow them. Its deploy command checks the environment argument on the first line of the prompt and, for a bad value, explains the valid environments and shows the usage `/deploy [environment]`. Its configuration command responds to a missing file by explaining where to place it, showing the expected format and providing an example. She asks the author to move the checks up and add that kind of guidance.